`pluginTrustMessage` is a Claude Code string setting that adds an organization's own text to the plugin trust warning shown in the `/plugin` details pane. It is managed-only, meaning that it goes in the settings an organization deploys. One use is confirming that plugins from an internal marketplace are vetted. The key is unset by default, and Claude Code then shows the standard warning alone. An example `managed-settings.json`:

```json
{
  "pluginTrustMessage": "All plugins from our marketplace are approved by IT"
}
```